**Q: For `custom_tool_use_id`, do I pass the tool's name, like "deploy"? Also unsure whether `is_error` wants a message string.**

Neither. In Claude Managed Agents (beta, header `managed-agents-2026-04-01`), `custom_tool_use_id` holds the `id` of the `agent.custom_tool_use` event, the event that announced the agent's call to your custom tool. That ID is how your `user.custom_tool_result` gets matched to its call. `is_error` is a boolean: `False` when the tool succeeded and `True` when it failed. The error text belongs in `content`.

In Python, with `event` as the `agent.custom_tool_use` event from the stream, a failure looks like this:

```python
client.beta.sessions.events.send(
    session_id,
    events=[
        {
            "type": "user.custom_tool_result",
            "custom_tool_use_id": event.id,
            "content": [{"type": "text", "text": "Deploy failed: branch is required"}],
            "is_error": True,
        },
    ],
)
```